Memory stores in Claude Managed Agents, which hold what agents remember, can be shared across multiple agents, with different access scopes. Anthropic gives an example of how the scopes might be arranged: an org-wide store might be read-only, while per-user stores allow both reads and writes.